**Which ID names the organization for Claude Code computers that need an API key**

The value to copy is the **Organization ID** under **Organization settings > Organization and access**; the **Parent organization ID** is the wrong one. Copy it once sign-in from Claude Code is turned on. To have a computer follow the Enterprise Admin Console while its developers keep API keys, place the ID inside an array in that computer's managed settings. The key is `allowedAdminConsoleOrgUUIDs`, which Claude Code versions before 2.1.336 ignore:

```json
{
  "allowedAdminConsoleOrgUUIDs": ["xxxxxxxx-xxxx-xxxx-xxxx-xxxxxxxxxxxx"]
}
```